**Q: Subagents are enabled on my agent, so it can start workflow runs too, correct?**

Not necessarily, because those are separate switches. In the `multiagent_20261001` configuration of a Managed Agents agent, the `workflows` member decides whether the agent can start workflow runs, and it is enabled or disabled on its own. With `type: "disabled"`, the agent cannot start them. With `type: "enabled"`, `inline_agents` states whether a run's plan can define inline agents, which are not saved, and `predefined_agents` lists the saved agents that a run's plan can use, each resolved to a specific version.

```json
{
  "workflows": {
    "type": "enabled",
    "inline_agents": {"type": "enabled"},
    "predefined_agents": [{"type": "agent", "id": "...", "version": 3}]
  }
}
```

Creating agents through the Claude API's `POST /v1/agents` is in beta and needs `managed-agents-2026-04-01` in `anthropic-beta`.